The `exclude_tools` field accepts a list of tool names, and the tools on that list are exempt when tool result clearing runs. It sits inside a `clear_tool_uses_20250919` edit, the strategy by which the Claude API removes the oldest tool results as context grows. Context editing is in beta, so the request also needs `context-management-2025-06-27`. This edit, in Python syntax, exempts web search:

```python
{"type": "clear_tool_uses_20250919", "exclude_tools": ["web_search"]}
```